The Assemble Pro plugin, found in the Claude marketplace, handles three construction estimating tasks according to its listing. Users can measure PDF drawings with it. They can price jobs from their own library. They can also build estimates and send them in Assemble. Together these functions cover the plugin's stated purpose of construction takeoff and estimating.